**Q: We run a parent organization with several child orgs on Claude. Can I report token usage for just two of them?**

Use the `organization_ids[]` filter on the Claude API's beta `GET /v1/organizations/analytics/usage` endpoint. It takes up to 100 child organizations, each by organization UUID or `org_` ID, and it requires an API key created at the parent organization level. Add `group_by[]=organization_id` to get values per organization.

```
GET /v1/organizations/analytics/usage?starting_at=2026-03-01T00:00:00Z&organization_ids[]=<first ID>&organization_ids[]=<second ID>&group_by[]=organization_id
```

An ID that is not one of the parent's child organizations matches nothing, so check your IDs if rows are missing. Child organizations with HIPAA readiness enabled are left out of the report, and naming one in the filter returns a 400 error. The key must have the `read:analytics` scope or be an Admin API key.